**How do I make Claude Code answer one prompt without opening the interactive session?**

Add `-p` to the `claude` command and follow it with your prompt. The long spelling, `--print`, does the same thing. Either one makes the run non-interactive. To ask about your codebase and have the response printed:

```bash
claude -p "What does the auth module do?"
```

The flag also works for tasks that change code. Here `--allowedTools` auto-approves the Read, Edit, and Bash tools so that Claude can investigate and fix a bug:

```bash
claude -p "Find and fix the bug in auth.py" --allowedTools "Read,Edit,Bash"
```

Most people pair `-p` with other CLI options as needed, although a few options, such as `--bg`, are rejected in combination with it.